Mei, a data engineer, wrote a script that counts the messages she sends in Claude Code. The totals came out far higher than what she remembers typing, especially on days when she left a `/loop` running.

Her script is a `UserPromptSubmit` hook, the handler Claude Code runs on a prompt before Claude processes it, and typed prompts are only one of its triggers. Claude Code also runs it when:

* a session-scoped scheduled task fires, including each `/loop` iteration
* a background subagent reports back to the session that started it
* another session sends a message to her main conversation

Before v2.1.328 there was one more trigger for `command`, `http`, and `mcp_tool` hooks: the output of code that Claude ran in a Code Mode session, when code could run in the background. Mei's count therefore covers all submitted prompts, including automated ones, so she should read it as more than her own typing.